Tomás pays for Claude Max himself and uses Claude Code with that account for a hobby game. He came across Anthropic's list of certifications in the Claude Help Center and was about to tell a friend that it describes his setup.

That list is about Anthropic's commercial products, such as Claude for Work and the Anthropic API. It names four credentials: a HIPAA-ready configuration (BAA available), ISO 27001:2022, ISO/IEC 42001:2023, and SOC 2 Type I & Type II.

Consumer products such as Claude Free, Pro and Max are covered separately, and so are accounts on those plans when they use Claude Code. Since Tomás runs Claude Code from a Max account, he falls on the consumer side. He should follow the link to the consumer information at the top of the Help Center's certifications article.